**Q: I remember `claude update` trying to show the managed settings approval prompt. Does my install script still need to handle that?**

Usually not. Before Claude Code v2.1.246, `claude install` and `claude update` tried to show the approval dialog for server-managed settings. Since then, both commands run on the last-approved settings, and the dialog waits for your next interactive session.

The exception is when Claude Code waits for the settings fetch at startup, such as on a Claude apps gateway deployment or with this managed setting:

```json
{
  "forceRemoteSettingsRefresh": true
}
```

In that case the dialog appears during the command itself, and an install run from a pipe fails with `Raw mode is not supported`.